**Three false assumptions about the Anthropic PHP SDK, corrected**

*"A model ID is the same string on every client."* On Amazon Bedrock, the SDK's `MantleClient` expects an `anthropic.` prefix, so Claude Opus 5.5 is requested as `model: 'anthropic.claude-opus-5-5'`. Adding the prefix does not make every model reachable. `MantleClient` lacks Claude Opus 5.6, Claude Sonnet 5.6, Claude Fable 5.2 and Claude Mythos 5.2.

*"A structured output class can be reused with any client."* The SDK does provide structured output helpers in the form of `StructuredOutputModel` classes. Two clients do not take them through at least version 1.22.0: `MantleClient` for Bedrock and `Foundry\Client` for Microsoft Foundry. Code for those clients describes the expected output with a raw schema. A shared library that serves several platforms has to account for this difference.

*"The answer is always in the first element of `content`."* This line looks harmless:

```php
echo $message->content[0]->text;
```

It throws when element zero is not a `TextBlock`. `$message->content` is an array whose elements may be `TextBlock`, `ToolUseBlock` or `ThinkingBlock` objects. With extended thinking enabled, for instance, a `ThinkingBlock` may come first. A test that passed on a reply beginning with text proves nothing about the next reply. Checking each block's type removes the assumption:

```php
foreach ($message->content as $block) {
    if ($block->type === 'text') {
        echo $block->text;
        break;
    }
}
```

This version prints the first text block wherever it sits in the array.